Tokens, the small units of text that Claude processes, are how Claude usage is counted. Reading the prompt, processing files, thinking and writing responses are all measured in tokens and all draw from the usage limit. The model determines what each token costs, and in general a more capable model costs more per token. Effort, the setting for how hard the model works, affects how many tokens a task uses. Higher effort gives more thorough responses but takes longer and uses limits faster.